A developer running a travel-booking assistant has connected her own S3 bucket and encryption key, and she wonders where to see who has been touching them. The records are in her own AWS logs.

With Enterprise Frontier Safeguards (EFS), in beta on Claude Platform on AWS, you see who reaches your Amazon S3 bucket and your customer-managed key by checking AWS CloudTrail. A customer-managed key is one you create in AWS KMS and register with Anthropic.

For the bucket, she reviews `AssumeRole` calls into the IAM roles that her setup created; these should come from the Anthropic AWS account that her setup file named. For the key, she reviews `Encrypt` or `Decrypt` calls; those from outside her team should show `userIdentity.invokedBy` as `aws-external-anthropic.amazonaws.com`. If she finds another caller, the next step is to contact her Anthropic account team.